`claude.googleapis.com` is the Google Cloud service that serves the API for Claude Models on Google Cloud (Anthropic managed), the Claude API run by Anthropic. It also defines the IAM permissions, and calls fail when it isn't enabled. Its companion, `anthropic-managed-claude.cloudpartnerservices.goog`, is the Marketplace service, and its job is to attribute the project's usage to your subscription. Both belong on every project that makes calls.

```bash
gcloud services enable claude.googleapis.com \
  anthropic-managed-claude.cloudpartnerservices.goog \
  --project=my-project-id
```